**Join dependency of Meeting SDK and RTMS bots**

The Meeting SDK bot in the Zoom plugin's Meeting SDK Bot (Linux) guide can join only while the owner is present, the owner being the holder of the OBF ("on behalf of") token. For that reason the guide lists retry logic as required. The RTMS bot, an invisible read-only service, has no dependency on participants, and the guide marks retry logic as not applicable to it because it is webhook-based.